For a meetup talk about the history of her debate-practice app, a developer wants one slide explaining why she switched models in the summer of 2024. She remembers that Anthropic's announcement used a bold phrase, and she'd like to quote it accurately rather than paraphrase from memory.

The wording appeared in the Claude Platform release note of June 20, 2024, which described Claude Sonnet 3.5 as "our most intelligent model yet." That note announced the model's availability across the Claude API, Amazon Bedrock, and Vertex AI.

Her slide should carry the model version and the date with the quote: Claude Sonnet 3.5, June 20, 2024. The word "yet" tied the claim to the models Anthropic had released up to that point, so the phrase records how Anthropic described Claude Sonnet 3.5 at its launch.